**Failed calls that leave events and failed calls that leave none**

Some failed tool calls never show up among a session's events. That happens when the agent invokes one of its tools directly instead of from a script, or when the named tool isn't in the session, for example after the developer removed it. Nothing runs, and the agent receives an error. Events are possible in a third kind of failure: the tool belongs to an MCP server that the API was unable to use. These rules come with async tools in Claude Managed Agents (beta header `managed-agents-2026-04-01`), where calls are a script's only means of reaching files, credentials or the network.